# Troubleshooting Workforce Identity sign-in in Claude Desktop on 3P

These entries cover Claude Desktop on 3P (Claude Desktop with third-party inference) on Google Cloud's Agent Platform, formerly Vertex AI, when users sign in at your own identity provider (IdP). Every attribute named here belongs to the `inferenceVertexWorkforceOidc` object, available since 1.10628.0.

**The app rejects the sign-in callback because of its referrer.** The authorization URL's host is accepted as referrer already, and other hosts have to be listed. Find the rejected host in the app log, which names it, and add it to `additionalRedirectReferrerHosts`. Separate multiple hostnames with spaces.

**The redirect port doesn't match what the IdP has registered.** An unset `redirectPort` means a new free port for each sign-in. Entra ID allows any loopback port, so leave it unset there. For a provider that matches the port exactly, such as Okta, set the port and register `http://127.0.0.1:<port>/callback`.

**The IdP registration says `localhost`.** Set `redirectHost` to `localhost`, which corresponds to `http://localhost:<port>/callback`. Use that value only when the registered URI specifies it; the other permitted value is `127.0.0.1`.

**You're unsure the issuer is written correctly.** Take the IdP's discovery URL and remove `/.well-known/openid-configuration`. Then open the discovery document: if its `issuer` value ends with a slash, end yours with one. The issuer must be HTTPS. The alternative is to leave `issuer` out and set both `authorizationUrl` and `tokenUrl`.

**The IdP rejects `offline_access` on this client.** Set the boolean `omitOfflineAccess` to `true`. Users then have to sign in again whenever the token expires.

**Users are prompted about once an hour.** Check whether `omitOfflineAccess` is on. Without a refresh token the app cannot renew silently, so turn it off unless the IdP really rejects the scope.